# How to prepare Claude Cowork for a Team or Enterprise organization

Owners of Team and Enterprise organizations can work through these steps when rolling out Claude Cowork. Cowork is on by default, except in organizations that have enabled HIPAA, where it stays off until an Owner turns it on in **Organization settings > Cowork**.

1. **Review network access first.** Before enabling Cowork, open **Organization settings > Capabilities** and check the settings under **Code execution**. Cowork follows the organization's current network egress permissions, the rules for outbound network access. Three things fall outside those rules: the web fetch tool, the web search tool, and MCPs (Model Context Protocol connections), including Claude in Chrome.

2. **Settle the allowlist before members start working.** Cowork applies network settings at the moment a session is created. A domain added to the allowlist, or a change to the network access mode, does nothing for a conversation that is already active. The member has to open a new conversation to get the updated settings.

3. **Connect the security team's tools.** Owners can stream Cowork events through OpenTelemetry to SIEM (security information and event management) and observability tools. The stream shows tool calls, file access, human approval decisions, and more. It does not replace audit logging for compliance purposes.

4. **Configure company branding.** Cowork displays the organization's branding, which includes a redesigned home screen tailored to the team. Owners on both Team and Enterprise plans set this up within **Organization settings**.